# Five mistaken assumptions about multiagent sessions in Claude Managed Agents

In a multiagent session on Claude Managed Agents (beta), several agents cooperate, each in its own session thread. These beliefs lead to bugs.

**"The session stream shows everything."** The stream at `/v1/sessions/{session_id}/events/stream` is the primary thread, and its view is condensed. For subagents, it carries the start and end of their work plus blocking events such as tool permission requests. The detail lives in each agent's own session thread.

**"A finished subagent stops taking up room."** A session holds at most 25 child threads at once, and an idle one counts until you archive it. Three kinds sit outside the limit: the primary thread, advisor consultation threads and the threads of a workflow run.

**"`running` means all agents are busy."** A single `running` thread is sufficient, and a running workflow run can produce the same session status with none of its threads at work. The status `idle` appears when no thread is working and a thread waits on your client.

**"An interrupted subagent tells the primary agent that it stopped."** It does not send the report that normally follows the end of a turn. A primary agent waiting on that child takes no new turn until something else arrives, for example a `user.message` or another thread's report.

**"Transcripts vanish when the work is over."** Sessions are stateful resources, and transcripts persist until you delete them. Managed Agents is not eligible for zero data retention (ZDR), apart from self-hosted Managed Agents under Legacy ZDR.